**Q: Am I right that Ramp's On-call Assistant is built on Claude Code? If so, how did they get it into production?**

Yes. Ramp Staff Software Engineer Austin Ray said On-call Assistant "has always run on Claude Code." He described it as essentially an AI SRE (site reliability engineer) that works on incidents to find their root cause and puts up pull requests with fixes.

Ray laid out the path in an Office Hours conversation with Anthropic's Boris Cherny. Ramp took what worked really well locally and proved it out there, building up the skills, MCPs and prompts that made the agent run well on incidents. The team then packaged that setup and had it run in a container with safeguards and guardrails.